**When a Claude research run gets refused, is it just thrown out of the average?**

I assumed Anthropic's DeepResearch Bench II numbers silently skip failures.

**Answer:** That depends on which of two reported figures you read. The first basis is the 44 tasks that every setting (a model at one effort level) answered and that the judge, Claude Opus 4.6, fully graded. A task with a stopped attempt in any setting is outside that set.

The second basis is all 50 tasks of Anthropic's subset. There a refused or stopped attempt counts as 0, and one answered attempt that the judge did not fully grade keeps its partial score. In the November 3, 2026 measurement, for example, Claude Opus 5.5 at `medium` scored 59.6% on the first basis and 54.6% on the second.